**How do I tell whether my existing EFS bucket supports Transcripts?**

*We already have a bucket connected for Enterprise Frontier Safeguards on Claude Platform. One of its roles is called `anthropic-efs-ingest`. I assumed any connected bucket could take Transcripts and Safety Cases.*

That assumption doesn't hold. On Claude Platform, the role names tell you whether a customer-owned bucket for Enterprise Frontier Safeguards (EFS, in beta) is eligible. Roles that begin with `anthropic-efs-<RoleDigest>-` indicate a bucket that can receive Transcripts and Safety Cases. Fixed role names, like your `anthropic-efs-ingest`, indicate one that can't.

In your case, you need to change to a new bucket. Then pick the new bucket under both of the workspace's storage settings: **Sealed Safety Data storage** and **Safety Case and Transcript storage**.